**Finding out what is running behind the conversation**

Ravi, a mobile developer, asked Claude Code to investigate three flaky tests, and Claude delegated parts of the work to subagents, the helpers it uses for side tasks. Ten minutes later he has lost track of which pieces are still going and has been scrolling up through the transcript to guess.

Typing `/tasks` answers the question. The command lets him view and manage background work in the current session, and the list includes subagents that have already finished, so completed helpers don't vanish from sight. The same command is also available as `/bashes`.

Ravi can run it even while Claude is writing a reply, because Claude Code runs `/tasks` immediately without interrupting the response.